**Q: My colleagues and I keep having the same conversation: our students have AI too, so what's the point of our assignments? Does the educators' course on Claude Academy deal with that at all?**

Yes. Lesson 4 of the AI Fluency for Educators course, "Applying AI Fluency to learning materials and assignments," addresses the challenge of maintaining academic integrity when students also have access to AI. Its emphasis is on assessment design: AI fluency helps educators create assessments that promote authentic learning.

The topic also appears in the lesson's exercise. If you choose to build a knowledge check quiz, the setup stage has you discuss your approach to academic integrity with the AI, explain the level of understanding you are assessing, and say whether the quiz is formative or summative.